For an event-planning tool with a forecast lookup, a new hire needs to know what Claude Haiku 4.5 works from once the organizer asks a second question. Thinking blocks hold Claude's reasoning, and a cache breakpoint marks where preceding content is cached. Take this request to the Claude API:

```text
User:      What's the weather in Paris?
Assistant: [thinking 1] [tool_use]
User:      [tool_result, cache breakpoint]
Assistant: [thinking 2] [text]
User:      [text, cache breakpoint]
```

The last user message is text rather than a tool result, so the API handles this version:

```text
User:      What's the weather in Paris?
Assistant: [tool_use]
User:      [tool_result, cache breakpoint]
Assistant: [text]
User:      [text, cache breakpoint]
```

Only `[tool_use]` is left in the first assistant message, and only `[text]` in the second. The cache misses from where `[thinking 1]` stood. That outcome also applies to Claude Sonnet 4.5, Claude Opus 4.1, Claude Opus 4 and Claude Sonnet 4, on platforms still serving them.